`pending` in a user profile's `programs.efs.status` (`Programs.Efs.Status` in C# and Go) calls for two actions from a platform onboarding a customer to Enterprise Frontier Safeguards (EFS): keep that customer's requests out of the workspace with EFS on, and check the status again later. The value means that Anthropic has not decided. As long as the user profile lacks Anthropic's EFS approval, Anthropic can refuse the customer's requests in a workspace with EFS on.